**Recording, quality, transcription, RTMS and UI samples for the Zoom Video SDK on Windows**

VSDK_CloudRecording starts and stops cloud recording. VSDK_ServiceQuality works with network statistics for quality monitoring. VSDK_TranscriptionAndTranslation offers live transcription with real-time captions. VSDK_RTMSDemo shows RTMS integration, which the samples guide in the Zoom plugin for Claude describes as "Real-time messaging". VSDK_DuilibDemo2 is a full UI demo, a complete GUI application. All five belong to Zoom's official set of Video SDK samples for Windows.